At a logistics company, a platform engineer called Oskar writes a shared helper that builds the Claude client for several internal teams. He wants the helper's settings argument to have exactly the type that the client accepts. On version 0.5.5 of the Anthropic TypeScript SDK he copied the shape into his own interface, which he has to keep in sync by hand.

He can use the SDK's own type instead. Version 0.5.7 of anthropic-sdk-typescript, released on 2023-07-19, exported the client's `ClientOptions` interface, so application code can refer to it. With 0.5.7 or later installed, Oskar deletes his copy and types the helper's argument as `ClientOptions`. If he also wants the SDK's type for request options, he needs version 0.6.1, released on 2023-08-23, which exported `RequestOptions`.